**Per-signal OTLP endpoint and protocol variables in Claude Code**

`OTEL_EXPORTER_OTLP_METRICS_PROTOCOL`, `OTEL_EXPORTER_OTLP_METRICS_ENDPOINT`, `OTEL_EXPORTER_OTLP_LOGS_PROTOCOL` and `OTEL_EXPORTER_OTLP_LOGS_ENDPOINT` each apply to one OpenTelemetry signal in Claude Code, either metrics or logs. When one is set, Claude Code uses it in place of the general protocol or endpoint setting for that signal. If managed settings set the general endpoint or protocol (v2.1.217 or later), Claude Code removes the matching per-signal values that a developer set.

```bash
export OTEL_EXPORTER_OTLP_METRICS_ENDPOINT=http://localhost:4318/v1/metrics
export OTEL_EXPORTER_OTLP_LOGS_ENDPOINT=http://localhost:4318/v1/logs
```